**What is WeInc in the Claude marketplace?**

WeInc is a plugin for Claude, listed in the Claude marketplace under the Websites category. Its listing describes the result as "A live website with its own link in seconds, right from Claude." There are two ways in. You can describe your business in the conversation, or you can paste a page from the chat, and in either case WeInc puts it online. The speed claim ("in seconds") comes from the plugin's own listing. You install it from its marketplace page with the Add to Claude button.